32 MiB became the largest file that Claude Code would take for one kind of upload when version 2.1.333 came out on November 30, 2026. The figure replaced an earlier maximum of 20 MiB, and it is measured per file. The uploads covered by this larger allowance are asset uploads made through the Artifact tool.